Snapping a picture of a receipt is how users of an expense-tracking app log a purchase. The developer can size the text instructions but has no idea how much the photo adds, and wants the total before sending it to `claude-opus-5-6`.

The Claude API's token counting endpoint handles images sent as base64. In the Python SDK, the app encodes the JPEG bytes and places an image block beside the text block in the user message:

```python
import base64

image_data = base64.standard_b64encode(data).decode("utf-8")

response = client.messages.count_tokens(
    model="claude-opus-5-6",
    messages=[
        {
            "role": "user",
            "content": [
                {
                    "type": "image",
                    "source": {
                        "type": "base64",
                        "media_type": "image/jpeg",
                        "data": image_data,
                    },
                },
                {"type": "text", "text": "List the items on this receipt"},
            ],
        }
    ],
)
print(response.json())
```

Here `data` holds the photo's bytes, and `input_tokens` in the response is the estimated total. An image with a `url` or `file` source returns an `invalid_request_error`.